**Amazon Bedrock user profiles as a three-item checklist**

Amazon Bedrock needs three things in place for user profiles, the records that tie Claude requests to end customers:

1. **Profiles.** Create them in an organization on the Claude API. Claude Platform on AWS is the alternative location.
2. **Links.** Every AWS account that will send user profile IDs to Bedrock is linked to the organization that creates the profiles.
3. **IDs.** Each ID is sent in the request body, and only on the requests that are able to carry one.